**Preventing an unplanned switch from standard to offline on Linux**

A Linux device with the standard Claude Desktop package can end up on the offline package if an apt repository within its reach holds an offline version equal to or newer than the installed one. In that case `apt` performs the replacement. Administrators of Claude Desktop on third-party (3P) who host the offline `.deb` avoid this by giving it a separate apt repository, one that devices meant to stay on the standard package don't reach.